**A type change in `agents.update()` is a full replacement**

`agents.update()` treats a new `type` in the `multiagent` block of a Claude Managed Agents (beta) agent as a replacement of the whole block. Three consequences follow. The complete new block has to travel in one call. A member that is left out takes its default, so omitting `workflows` when moving to `multiagent_20261001` leaves dynamic workflows on. Sessions that existed before the update are unaffected and keep the old block.